**Running model-written Python or TypeScript against MCP tools**

When a Rust-based Model Context Protocol (MCP) host wants the model to write Python for code mode (programmatic tool calling, in which a sandboxed script invokes the tools), it can look at a minimal interpreter made for AI use cases that performs no I/O by default. That interpreter is Monty, which is experimental. If the model should write TypeScript and the host is in Python or Rust, the example is a library that incorporates code mode concepts and has low-level Rust support, named pctx, which is early-stage. Neither is endorsed, and their maturity needs checking.